An operations manager at an architecture practice keeps a spreadsheet of who holds which title in each software tool. The practice is about to run its Claude sign-in settings from one company-wide place, and he needs to know whether new titles come with it.

Two do. The admin console for Claude's centralized management adds the roles of parent organization owner and parent organization admin. Both are named for the parent organization, which represents a company across its Claude Enterprise and Claude Platform organizations. The console is at admin.claude.com, and Anthropic announced it in beta on November 5, 2026.

His existing rows stay in the spreadsheet, because each organization keeps its own members and roles. During setup, an eligible admin of any organization under the parent proposes the parent organization admins, and eligible admins of any remaining organizations approve.